The Finance plugin for Claude accepts data in two ways. Users can connect their ERP (enterprise resource planning system), data warehouse and spreadsheet tools via MCP (Model Context Protocol), which gives the plugin direct access to the data. Alternatively, they can paste data or upload files for analysis. Both routes are described in the plugin's listing in the Claude plugin marketplace.